**If my token is valid and has the right scopes, any Zoom endpoint should accept it, shouldn't it?**

Not necessarily. The Token and Scope Troubleshooting guide in the Zoom plugin for Claude warns that some endpoints cannot be used with some token types. For that reason, one of its common fix patterns is to validate that the endpoint really supports your app type, whether that is Server-to-Server OAuth, a General App with User OAuth, a Chatbot, Meeting SDK or Video SDK. The guide assigns the plugin's zoom-rest-api skill the job of tying a failing endpoint to both its required scopes and its app type.